**I administer Claude for our company. If I set a Microsoft 365 write tool to Always allow, a person still signs off somewhere, don't they?**

Not in every situation. Write tools are the Microsoft 365 connector tools that take actions, like sending an email or posting a Teams message. Once an admin sets one of them to Always allow, Claude may use it without asking anyone first in two settings: "Automatically approve" mode, and some scheduled tasks. Examples of such tasks are a cloud scheduled task set to "Automatically approve" and a Claude Code routine. These cases work differently from the confirmation prompts that users see in chat and Cowork outside "Automatically approve" mode, so consider them before you pick Always allow for a tool.